Kenji, a site reliability engineer, is trying out Claude Code's detailed beta tracing. His usual collector has stopped showing the logs he expects, and he has spent an hour rechecking `OTEL_LOGS_EXPORTER` and `OTEL_TRACES_EXPORTER`.

He is looking at the wrong variables. While detailed beta tracing is active, Claude Code exports logs and traces to the address in `BETA_TRACING_ENDPOINT` instead of sending them through the logs and traces exporters. Kenji should look for his data at whatever that variable points to.

His company's managed settings may also matter. On v2.1.251 or later, Claude Code removes a developer-set `BETA_TRACING_ENDPOINT` when a managed setting decides where logs or traces go, for example a generic or logs/traces endpoint or credential, or an `otelHeadersHelper`. A managed endpoint or credential for metrics only leaves his value in place.